Findings from parallel subagents may need checking, may have gaps, or may depend on an earlier stage of work. Anthropic's orchestration mode example for the Claude API, a session switch for default fan-out, gives the model a matching technique for each case: a verification wave to recheck findings, a completeness critic to look for omissions, and multiphase sequencing to run stages as separate workflow calls. All three are listed as quality patterns in the description of the Workflow tool.